**Q: Do I get to see a plan before the strip profile skill starts making slides? I hate reworking a finished deck.**

Yes, a planning checkpoint comes before any slide is built. Anthropic's fsi-strip-profile skill (investment-banking plugin, anthropics/financial-services) tells Claude to print an outline to chat with 4-5 bullet points per item, using actual numbers and no placeholders. Claude is also told to print its style choices: fonts, colors given as hex codes, and the chart type for each data set. It then seeks your alignment with the question "Does this outline and visual strategy align with your vision?" That is your chance to change content or styling before building begins.